**Telling memory document changes from memory store changes**

A change to an agent memory document's content or path is logged in Anthropic's Compliance API activity feed as `platform_memory_updated`. A change to the name, description or metadata of an agent memory store has a different type, `platform_memory_store_updated`. Creation and deletion follow the same split: documents produce `platform_memory_created` and `platform_memory_deleted`, and stores produce `platform_memory_store_created` and `platform_memory_store_deleted`. Archiving a store is recorded as `platform_memory_store_archived`.

```
GET /v1/compliance/activities?activity_types[]=platform_memory_store_updated
```